The skills feature of Claude Managed Agents (beta), which gives agents reusable, filesystem-based domain expertise, supports six Claude 4-generation models. Four are Opus models: `claude-opus-4-8`, `claude-opus-4-7`, `claude-opus-4-6`, and `claude-opus-4-5-20251101`. One is a Sonnet model, `claude-sonnet-4-6`, and one is a Haiku model, `claude-haiku-4-5-20251001`. These are supported in addition to the Claude 5-generation models on the list.